Creating a second, non-ZDR organization is not the only way to get Covered Models such as Claude Fable 5 into Claude Code and Cowork. (ZDR is zero data retention, which blocks these models because they require 30-day retention.) An organization on a HIPAA-ready Claude Enterprise plan can stay in one organization through two steps in order: its Anthropic account team turns on the HIPAA configuration, and then the Primary Owner applies it to Claude Code (local mode) and Cowork (local mode).